**If I switch my Managed Agents environment to self-hosted, who secures the container?**

You do. In Claude Managed Agents, an environment with `config.type: "cloud"` has Anthropic running the container, so lifecycle, hardening and networking are Anthropic's job. With `config.type: "self_hosted"`, tools such as bash and file operations execute on your infrastructure, and all three responsibilities move to you. Harden the container by running it as a non-root user, mounting the root filesystem read-only and dropping capabilities. Outbound traffic from the sandbox is limited only by what your VPC or firewall permits, so write those egress rules yourself. The `web_search` and `web_fetch` tools fall outside those rules, since they execute on Anthropic's servers in either environment type.